**Questions and answers: timing and comparators in the employment-legal investigation checklists**

These answers concern the evidence checklists in the internal-investigation skill of the employment-legal plugin, published in Anthropic's claude-for-legal GitHub repository.

**Which version of a policy does the HR checklist ask for?**
It asks for the one that was in force when the alleged conduct took place. The item reads:

```yaml
  - id: 8
    source: "Relevant policies — harassment, code of conduct, reporting
             procedures (version in effect at time of alleged conduct)"
    status: open
    notes: ""
```

**Does that rule extend to who reported to whom?**
Yes. Item 9 of the HR checklist is "Org chart and reporting relationships at time of alleged conduct."

**How else does the HR checklist deal with dates and history?**
Review of the parties' email and messages covers the relevant date range. Calendar records are sought for meetings or events that come up in accounts. Looking further back, the list includes the respondent's performance history, prior complaints and prior discipline, and a separate check of the HR system for earlier complaints against the respondent.

**Where do HR witnesses come from?**
They are identified from the accounts of the complainant and the respondent, both of whom are themselves listed for interview.

**What is comparator data, and is it the same in every checklist?**
It is information on how others were treated, and the wording differs by template. The HR checklist asks how similar situations were handled. The whistleblower checklist is narrower, seeking the treatment of similarly situated employees who did not engage in protected activity.

**Which checklist includes a timing analysis?**
The whistleblower one does. Its item 8 examines how close the protected activity was to the adverse action taken against the complainant.